After splitting her instructions for Claude Code into several files, Mei, a technical writer, realized that nothing in the main file said the other documents existed or what they were for. Her API details and usage examples simply sat in the same folder.

In a Claude Code skill, `SKILL.md` is the required file that provides overview and navigation, and it should reference the supporting files. Those references tell Claude what each file contains and when to load it. Mei can add a short list of Markdown links to `SKILL.md`:

```markdown
## Additional resources

- For complete API details, see [reference.md](reference.md)
- For usage examples, see [examples.md](examples.md)
```

Each line pairs a purpose with a file. Claude can then open `reference.md` when a task calls for API details and `examples.md` when it calls for usage examples.